Stolen data needs a way off the machine, so closing unneeded outbound connections limits what a compromised server can do. A user running Model Context Protocol (MCP) servers locally sorts them into two groups. Those that require no network get none, which for a server in a container means the `--network=none` flag. For the others, the user should know the expected destinations, and an outbound-filtering firewall or an egress proxy with a domain allowlist can hold them to that list. This practice is network egress control.